Typical uses of the Claude Tag API, a beta for Claude Enterprise organizations, concern Claude Tag, which is Claude working as a Slack teammate. They are:

- enabling Claude in approved channels only
- storing configuration in version control
- managing Claude Tag through Terraform
- auditing Claude Tag settings
- letting a script give a channel its tools

The API doesn't replace claude.ai entirely. Some tasks remain there, and connecting a Slack workspace is one of them.